Steph Soderborg of Anthropic began her feature-request consolidation with Claude Tag, the product that brings Claude into Slack, by giving Claude three things: the search targets, a one-sentence definition of a match, and a pasted example of the output she wanted, which was a seven-entry list from a previous launch. Anthropic's August 28, 2026 article adds that she works with Claude in a private channel, sending full instructions up front on where to search, what counts as a match, and usually an example of the output format.